**Q: The whole team has started mentioning `@claude` in GitLab, and spend is climbing. Which knobs bring it down?**

Claude Code in GitLab CI/CD (beta) costs runner compute minutes and API tokens, and three measures keep them in check:

- **Specific commands.** A precise `@claude` comment reduces unnecessary turns, such as `@claude fix the TypeError in the user dashboard component`.
- **Per-run limits.** Set an appropriate `--max-turns`, the CLI flag that limits back-and-forth iterations, and a job `timeout`, GitLab's job-level keyword that limits total execution time:

```yaml
timeout: 30m
```

- **Limited concurrency.** This controls how many runs happen in parallel.

Flags may vary by Claude Code version, so run `claude --help` in your job to see the supported options.